**What runs inside the container in riv2025-long-horizon-coding-agent-demo, and which AWS services does it lean on?**

The Bedrock AgentCore Runtime in this archived re:Invent 2025 demo runs an ARM64 Docker container. In the architecture laid out by the onboarding guide, `bedrock_entrypoint.py` sits at the top and leads to `claude_code.py`, which has `security.py`, `git_manager.py` and `github_integration` beneath it. Outside the container, the agent depends on AWS Secrets Manager for secrets, SSM Parameters for state coordination and ECR for the Docker image. Its logs go to CloudWatch Logs through OTEL/ADOT, meaning OpenTelemetry and the AWS Distro for OpenTelemetry.